**Decision guide: choosing `ZoomMtg.init()` options for Zoom Client View**

`ZoomMtg.init()` initializes Client View, the full-page meeting interface of the Zoom Meeting SDK for Web. These questions, based on the options listed in the Zoom plugin's Client View skill, help decide what to pass.

**Where should the user land after leaving?** This answer is mandatory. `leaveUrl` is the one required option, a string holding the redirect URL, such as `'/meeting-ended'`. The skill's sample call adds `patchJsMedia: true`, `disableCORP: !window.crossOriginIsolated` and the `success` and `error` callbacks.

**Which view should open first?** Set `defaultView` to `'gallery'`, `'speaker'` or `'multiSpeaker'`. Leaving it out gives `'speaker'`.

**Which sharing mode applies?** `sharingMode` takes one of two strings, `'both'` or `'fit'`, and `'both'` is used when nothing is set.

**Should any controls disappear?** The following booleans are all false by default, so each must be set to true to take effect:

- To hide the invite button, use `disableInvite`.
- To hide the call out option, use `disableCallOut`.
- To hide the record button, use `disableRecord`.
- To hide the join audio option, use `disableJoinAudio`.
- To skip the audio/video preview, use `disablePreview`.
- To hide the "Share tab audio" checkbox, use `hideShareAudioOption`.
- To turn off picture-in-picture (PiP) mode, use `disablePictureInPicture`.
- To remove the Zoom logo, there is `disableZoomLogo`, which is deprecated.

An app that wants gallery view with no invite button would therefore pass `leaveUrl`, `defaultView: 'gallery'` and `disableInvite: true`.